Logs from a ticket-resale site's fraud-review agent keep arriving as plain text, although the settings file asks for JSON:

```yaml
logging:
  format: json
```

A self-hosted Claude Managed Agents server resolves each setting in a fixed order. Every setting has a key in the settings file, and most also have an environment variable. A variable overrides the file, and the file overrides the default. If `CMA_LOGGING__FORMAT=text` is in the server's environment, it wins over the file's `json`. With that variable removed, the file's value beats the default, `text`.

A misspelled key can be ruled out. The server doesn't start if its settings file has an unknown key, and the error says where the key is. A running server with an unexpected value points toward an overriding variable, or toward an edit that hasn't been applied with a restart.